**An object just landed under `safeguards-data/slab/` rather than `slab/`. Does that count, and can I send real requests now?** *Enterprise Frontier Safeguards, Claude Platform on AWS.*

It counts, but wait. The first new object under either `slab/` or `safeguards-data/slab/` in your bucket starts a 10-minute wait. Until those 10 minutes pass, send only test requests with no sensitive data. Before your bucket selection takes effect, Sealed Safety Data (prompts, responses and model reasoning encrypted in Anthropic's format) might go to Anthropic-managed storage.

One exception applies: if another workspace already sends data to this bucket, new objects don't show that your change took effect, so ask your Anthropic account team before sending real traffic. Enterprise Frontier Safeguards is in beta.